The config file for a karaoke bar's song-request bot has a single line reading `sonnet_overhead = 497`, written when the bot ran on Claude Sonnet 4.6. After an upgrade to a newer Sonnet, the nightly forecast overshoots.

That number is the tool use system prompt, which the Claude API adds when a request includes `tools`, such as the bot's song-catalog function. Its size belongs to a specific model version, not to the Sonnet family. With `tool_choice` `auto` or `none` and at least one tool, the counts are:

- Claude Sonnet 4.6: 497 tokens
- Claude Sonnet 5: 354 tokens
- Claude Sonnet 5.5: 286 tokens
- Claude Sonnet 5.6: 285 tokens

The fix is one entry per version, updated whenever the model changes. A move from Claude Sonnet 4.6 to Claude Sonnet 5.6 lowers this part by 212 tokens per request. Tool definitions and call and result blocks are counted separately.